Diego's refactoring agent sometimes needs a second opinion. He currently pauses the run, sends a separate request to another model and pastes the answer back in by hand.

The advisor tool in the beta Messages API is worth using here: each advisor call returns advice text that the worker model, the model doing the task, sees. Its definition needs `type: "advisor_20260301"`, `name: "advisor"` and a `model` field, which is required. In the example, `MODEL_ID` is a placeholder for a real model ID.

```json
{"type": "advisor_20260301", "name": "advisor", "model": "MODEL_ID"}
```

Everything else is optional: `allowed_callers`, `cache_control`, `caching`, `defer_loading`, `max_tokens`, `max_uses` and `strict`. Diego can set `max_tokens` (minimum 1024) to bound the advisor's output per call, and `caching` to cache the advisor's own prompt, which is otherwise not cached.